A freelance developer named Hana watches her spending closely. She has built up a long Claude Code conversation about a client's payment module, and she wants a second worker to write tests that depend on all of that background. Her habit is to brief a new subagent from scratch.

A fork is the cheaper choice for this task. A fork is a subagent that inherits the entire conversation, and it shares the parent conversation's prompt cache. A non-fork subagent has a separate cache. Because the fork's system prompt and tool definitions are identical to the parent's, its first request reuses what the parent already cached. For tasks that need the same context, that reuse makes a fork cost less than a fresh subagent.

Hana types `/subtask` followed by the task, or `/fork` if agent view is turned off. The fork still sends its own requests, which count toward her usage limits.